Right after you register a Google Cloud bucket with the Admin API for customer-owned storage in Enterprise Frontier Safeguards (beta), save the value that looks like `estrg_01SDCCSbTxrXDpWc1phhtcfK`, because the remaining setup steps refer to the bucket's record by it. This value is the `id` of the returned object, whose `type` is `external_storage`. Expect `status.type` to read `pending_configuration` and `setup_template_version` to be null at this stage. The object also carries `display_name`, `user_profile_id`, `provider_config`, `created_at` and `updated_at`.